Tinyphone, a Claude marketplace plugin for managing a kid's or a parent's iPhone, has a set of actions that come with a check first. Its listing states that Claude asks the user before it deletes, erases, restarts or updates a phone. The listing says Claude also asks before it removes a passcode, turns on Lost Mode or invites someone.